**Claude put an "Unverified" label on my connector while my MCP App was open. What's wrong with my server, and will my users see that?**

The label doesn't indicate a fault in your server. While the MCP App of a custom connector (an MCP server added to Claude by URL) is open, Claude can mark the connector **Unverified** in the conversation, in the side panel, and in full screen. The mark means only that Anthropic hasn't verified the connector. As for your users, people who install the connector from a listing in the Connectors directory don't see the **Unverified** mark.